**A wrapper script that background sessions skip**

Kwame's organization starts every Claude Code process through its own program, which injects credentials. He named a script `claude` and placed it earlier on `PATH`. It runs when people type `claude`, but tasks sent to the background never pass through it.

Claude Code background agents are hosted by a supervisor, a per-user process that outlives the shell. The supervisor and its workers start Claude Code from a fixed path and don't look up `claude` on `PATH`. Every background agent therefore bypasses a wrapper placed there, whether that corporate launcher applies sandboxing, network controls, or credential injection.

Kwame should configure the launcher with the `processWrapper` setting, which prefixes the supervisor and its workers with it. A running supervisor keeps its old launch configuration, so after deploying the setting he runs:

```bash
claude daemon stop --any
```